`references/apps-sdk-messages.md`, one of the reference files in the `build-mcp-app` skill of the `mcp-server-dev` plugin (anthropics/claude-plugins-official), documents the `App` class API. It describes messaging between three parties in an MCP app: the widget rendered in chat, the host that displays it, and the MCP server. The file also covers lifecycle and supersession.